**Q: Our Claude setup is on Google Cloud, the Anthropic managed option. What URL and credential do I use to get rid of a telemetry destination there?**

On Google Cloud (Anthropic managed), call `claude.googleapis.com` and pass a gcloud access token as the bearer token. The beta Delete a Telemetry Destination request looks like this:

```bash
curl https://claude.googleapis.com/v1/projects/$ANTHROPIC_GOOGLE_CLOUD_PROJECT/locations/global/claudeOrganization/invoke/v1/organizations/telemetry_destinations/$DESTINATION_ID \
    -X DELETE \
    -H 'anthropic-version: 2026-10-21' \
    -H "Authorization: Bearer $(gcloud auth application-default print-access-token)"
```

The URL contains your project in `ANTHROPIC_GOOGLE_CLOUD_PROJECT`, followed by `locations/global/claudeOrganization/invoke` and then the endpoint's path. The token comes from `gcloud auth application-default print-access-token`. Set `DESTINATION_ID` to the `tdst_...` ID and verify it, because a deleted destination can't be read, listed, or restored.